Where an edit goes, what it changes and why it is useful are the three things shown for each proposed CLAUDE.md update. The location comes first, as a line like "File: ./CLAUDE.md" plus a placement such as a new Commands heading after `## Architecture`. A diff follows, in which `+` marks each added line. Last is a "Why this helps:" note, for example saying that documenting build commands saves future sessions from inspecting `package.json`. This format is prescribed by the update guidelines of the claude-md-improver skill in Anthropic's CLAUDE.md Management plugin.